**Q: Quick rundown of the environment methods in the Anthropic Rust SDK, with return types?**

They are beta methods on `client.beta().environments()`, and there are six:

| Method | Endpoint | Returns |
| --- | --- | --- |
| `create(EnvironmentCreateParams)` | `POST /v1/environments` | `BetaEnvironment` |
| `retrieve(EnvironmentRetrieveParams)` | `GET /v1/environments/{environment_id}` | `BetaEnvironment` |
| `update(EnvironmentUpdateParams)` | `POST /v1/environments/{environment_id}` | `BetaEnvironment` |
| `archive(EnvironmentArchiveParams)` | `POST /v1/environments/{environment_id}/archive` | `BetaEnvironment` |
| `list(EnvironmentListParams)` | `GET /v1/environments` | `Page<BetaEnvironment>` |
| `delete(EnvironmentDeleteParams)` | `DELETE /v1/environments/{environment_id}` | `BetaEnvironmentDeleteResponse` |

Four of them return a single `BetaEnvironment` when awaited. The exceptions are `list`, which returns a page of environments, and `delete`, which returns `BetaEnvironmentDeleteResponse`. Archiving and deleting are separate methods with separate endpoints.